A one-line user question can produce a much larger input token count than its length suggests once an application offers Claude a set of functions. The text that names each function, explains what it does and lays out its parameters is sent to the model with the request, so it is counted and priced as input. On the Claude API, that text is the content of the `tools` parameter: tool names, descriptions and schemas.